Lucía is drawing a diagram for a language-exchange events site, showing where each Terraform run lands. She has a laptop login, a CI federation profile and an admin credential, and no idea which workspace to draw under each.

In the Anthropic Terraform provider, the answer depends on the credential's type and OAuth scopes:

- A login acts in the workspace picked at sign-in, otherwise in the organization's default workspace.
- A federation profile acts in its rule's workspace. If the rule covers all workspaces or more than one, it acts in the workspace from the profile file's own `workspace_id` setting, not the provider block's.
- A workspace-scoped Developer API key acts in the workspace it is scoped to.

The first two lines don't apply when the only scope is `org:admin`. A federation or login token like that is organization-level, as is an Admin API key, and a block using one can't set `workspace_id`.